**Questions and answers: who builds Ramp's agent automations?**

These answers come from Ramp CTO Rahul Sengottuvelu and Staff Software Engineer Austin Ray, speaking in Anthropic's Office Hours with Boris Cherny series.

**Does one central team own every automation?**
No. Sengottuvelu called the process "surprisingly, very decentralized." Certain teams maintain abstractions: the team behind Inspect, Ramp's background agent, maintains one that is a bedrock for a lot of automations. Competing harnesses also exist, and Ramp wants more of them.

**Why would other teams build on a shared platform?**
Because it is a good product, in Sengottuvelu's telling. The aim is to build something great enough that other teams are incentivized to build on top of it, while keeping a culture of not preventing anybody from doing what they want.

**Where do platform ideas come from?**
Ray named two origins. One is "desire paths": people express a want for the same sort of thing, or build the same thing separately, and the platform team then makes a solid version. The other is the platform team's own vision of what will be needed when the model gets smarter.

**Can one person's project become a platform?**
It can. When someone's AI spending jumps far above their usual level, Ray or Sengottuvelu asks what they are working on. If the work is platformizable, they collaborate to expand its impact and reduce costs later; if it is a mistake, they help with that.

**What does going from local to shared look like?**
Ray pointed to On-call Assistant, essentially an AI SRE (site reliability engineer) that root-causes incidents and puts up pull requests with fixes, and that has always run on Claude Code. Ramp proved it out locally, built up the skills, MCPs and prompts, and then packaged it to run in a container with safeguards and guardrails.